Picture a turn with three tool calls under extended thinking, the Claude API's `budget_tokens` mode. By default Claude thinks before the first call and does no further thinking as the three results come in. Getting thinking after those results takes a beta, and a model on which interleaving works. Claude Opus 4.6 doesn't qualify and needs adaptive thinking instead. The beta to send is `interleaved-thinking-2025-05-14`.